The author of a podcast show-notes generator lists two backup models, lowers `max_tokens` on the first, and assumes that the second picks up the same lower cap.

It doesn't. In server-side fallback, the beta Claude API feature (header `server-side-fallback-2026-07-01`) that retries safety-classifier refusals, every attempt is built from the original request plus its own entry. Nothing passes from one attempt to the next, so the cap is repeated:

```json
{
  "fallbacks": [
    { "model": "<first permitted model>", "max_tokens": 800 },
    { "model": "<second permitted model>", "max_tokens": 800 }
  ]
}
```

The `messages`, `system`, `tools`, `tool_choice`, and other fields reach each attempt unchanged, and all attempts use the request's `service_tier`. Because `max_tokens` bounds only one attempt's output, a stream that spans several attempts can total more than 800 tokens.